**Q: How do I decide whether a town deserves its own page on my site? And what about the towns where I honestly have nothing special to say?**

The seo-ai-visibility skill in Anthropic's small-business plugin covers both cases in its content rewrite guide. A location page earns its existence with something true and specific to that place. The guide's examples are the buildings served there, the response time from the shop, a local job, or a permit or code particular to the town. When there is nothing specific to say about a town, the guide says to list it on the main service-area page instead. It calls that listing a better outcome than a thin page.